**Writing integration tests against the Claude Tag API. Which error code should I assert on when I send an oversized or out-of-range credential field?**

Assert on the status alone, because there's no code to match. When a field in a Bundle credential request falls outside its length, entry count or range limit, the Claude Tag API (beta, Claude Enterprise only) responds with `400` and no error code.

Three cases cover the kinds of limit: a 256-character `display_name` (length, maximum 255), nine `path_prefixes` entries (count, maximum 8) and a `jwt_lifetime_seconds` of 3,601 (range, 1–3,600). When such a request was adding a credential, nothing is stored. Keep these tests apart from the full-Bundle case, which does carry a code: `credential_limit_exceeded`, returned once a Bundle holds 100 credentials.